Two estimators at a stamping plant discover they have been pricing the same job, one from the customer's first request and the other from a corrected version sent later. Their sales manager wants to stop it from happening again. The customer-inquiry-intake skill in Anthropic's Claude for Manufacturing plugin addresses this failure when a request for quotation (RFQ) comes in.

The skill tells Claude to detect a revision of an earlier RFQ and link it to the original instead of creating a duplicate. The link is made by setting the field `supersedes_rfq`. The skill explains the risk: a revised RFQ that quietly becomes a second inquiry is how a plant ends up quoting the same job twice against different requirements and then sending both quotes. One signal worth checking is the customer's own reference reappearing.